**Filling empty progress blocks under adaptive thinking on Claude Sonnet 5.5**

Three steps put a readable summary of each between-tool note on screen when Claude Sonnet 5.5 runs with adaptive thinking. First, render every `thinking` block that contains text. Second, opt in to the beta by naming `thinking-display-updates-2026-08-18` in the `anthropic-beta` header. Third, add this field to `thinking`, since the default leaves progress-update blocks without text:

```json
"display": "updates"
```

Ruby developers write the field as `display_`, while C# and Go developers write `Display`. Requests that use `between_tools` instead of adaptive thinking must omit the field, or they get a 400 error.